**`billing_group_ignored`: the first field to check when group spend is missing**

`billing_group_ignored` is a field that can appear on `spend.metered` events, which the Claude apps gateway writes to its audit log for each request that counts toward spend. It matters when a developer's cost doesn't show up in their group's total. Start by pulling that developer's `spend.metered` events that lack a `billing_group` field, then see whether those events carry `billing_group_ignored`. Its presence or absence points to different causes. Logging spend by group needs Claude Code v2.1.327 or later on each gateway replica and on developers' machines.